Marek, a systems administrator at an insurance firm, keeps getting `404` when he asks the Claude API how his organization distributes Claude Code settings. He has checked the URL three times for typos and found none.

On the Get Claude Code Managed Settings Configuration endpoint, `GET /v1/organizations/claude_code/managed_settings/configuration`, a `404` can come back even when the path is correct. Two causes produce it. One is a request that lacks the beta header, which every call must include:

```bash
-H 'anthropic-beta: ce-claude-code-managed-settings-2026-10-06'
```

The other is an organization that has not been enabled for this beta. Marek should first confirm that his script sends the header with that exact value. If it does and the `404` persists, the organization's access is the thing to check: the Claude Code Managed Settings API is in beta and available to Claude Enterprise organizations only. The call also needs an organization-level Admin API key with the `read:claude_code_managed_settings` scope.